The owner of a comic-book subscription service keeps a small PHP file of shortcuts, one for each fixed label that Claude Managed Agents (beta) objects used to demand. One shortcut points to `Anthropic\Beta\Sessions\Events\ManagedAgentsTextBlock\Type::TEXT`.

With the PHP SDK for Claude API version 2026-10-21, most of that file can go. A required `type` that has only one possible value is now a plain string property, with that value as its default. `Anthropic\Messages\TextBlockParam` already worked this way. Nearly all of the affected properties belong to Managed Agents classes under `Anthropic\Beta`, and their single-case enums have been removed.

Two details shape the cleanup. `withType()` accepts only the string now, so an enum case no longer works there. Optional properties are different: the `type` of `Anthropic\Beta\Environments\BetaPackages`, for example, keeps its enum, so shortcuts for optional properties stay valid.